**Q: I found a folder called submit-solution inside the agent-decomposition workshop in Anthropic's cwc-workshops repo. What is it for?**

It holds a skill, a file of instructions for Claude, at `agent-decomposition/.claude/skills/submit-solution/SKILL.md` in the GitHub repository anthropics/cwc-workshops. The skill belongs to StockPilot, the Code with Claude 2026 workshop in which attendees decompose an inherited inventory-management agent for an outdoor-gear retailer. Once an attendee has finished, the submit-solution skill has Claude guide them through committing their decomposition of `agents/starter/agent.py` and opening a pull request. That pull request carries two things: the attendee's solution and their feedback on the workshop. The workshop's README labels these files as workshop materials that are not maintained and not accepting contributions.